A request such as "the contracts updated last month" combines a kind of document with a time window. It is the sample query in the Claude marketplace listing for the Voltn connector, which supports date filters and can locate files stored on the Voltn file sharing platform by name, by full-text match or by meaning.